A construction-bid estimator needs a timeline for project managers: which jobs the lead agent handed out (electrical, plumbing, roofing) and what came back. The developer considered making every agent write to a log file.

The session stream of Claude Managed Agents (beta) already holds that record. In a multiagent session this stream is the primary thread, where the coordinator runs, and two events on it cover the exchange:

| Event on the primary stream | Timeline entry |
|---|---|
| `agent.thread_message_sent` | The coordinator gave an agent a task or follow-up |
| `agent.thread_message_received` | An agent's report or question reached the coordinator |

An incoming message may be a question, so the label "estimate delivered" doesn't always fit. The table is also valid only for the primary stream. Direction is relative to the thread whose stream carries the event, so on the roofing agent's own stream "received" marks a message arriving at that agent.